Blocking every model that would store requests or responses is appropriate only in an AWS account that has zero data retention (ZDR), and only after some checks. Does the account or project serve Claude Fable? The mode `none` can block it, so leave the mode unchanged. Did a checked model's `allowed_modes` omit `none`? Don't change it then either. Is the account or a project set up for Enterprise Frontier Safeguards? Ask your Anthropic account team beforehand. With those cleared, repeat this AWS CLI command for Amazon Bedrock's `bedrock-runtime` endpoint in each region in use:

```bash
aws bedrock put-account-data-retention --mode none --region us-east-1
```